Claude Managed Agents for Amazon Bedrock and Claude via AWS AI Factories are the two new ways to build with Claude on AWS that Anthropic announced at AWS re:Invent. The first is a service for building and running agents, and the second brings Claude models into a customer's own data center. Anthropic presented the pair as giving customers more choice in how they build agents and where they deploy Claude.